A message thread on the Claude API has two time limits. It expires 5 minutes after its last request, and it is deleted within 1 hour of its last use. A thread is started by a first request that includes the full conversation, after which requests send just the new messages and the previous response's ID. Anthropic stated these limits when it announced message threads in public beta on November 2, 2026.